**Create a Memory and List Memories (Claude API beta)**

Create a Memory and List Memories are operations in the Claude API beta reference that work on the `memories` collection of a memory store. Memories are nested under a store, so both paths include a `memory_store_id`. POST on the collection creates a memory, while GET on it lists the memories.

```
POST /anthropic/v1/memory_stores/{memory_store_id}/memories
GET /anthropic/v1/memory_stores/{memory_store_id}/memories
```